The `tool_result` content block is placed in a message with the `user` role when your code returns a tool's output through the Claude Messages API. Its `content` carries the output. Its `tool_use_id` repeats the `id` of the `tool_use` block, the block in which Claude made the call, so the two IDs match.

```json
{
  "role": "user",
  "content": [
    {
      "type": "tool_result",
      "tool_use_id": "toolu_01T1x1fJ34qAmk2tNTrN7Up6",
      "content": "Morning fog, then sun. High of 64°F, wind 15 mph."
    }
  ]
}
```